**HubSpot and Salesforce compared in the small-business plugin**

Anthropic's small-business plugin documents how Claude should call these two customer-record systems, and its connector notes describe quite different patterns.

| | HubSpot | Salesforce |
|---|---|---|
| Before a query | Call `tool_guidance` before `query_crm_data`, and confirm property names with `search_properties` | Run `discover` with the goal in plain words to get ranked operations, then `describe` the chosen one and read its parameters |
| Reading | `search_crm_objects` for lists and filters, `get_crm_objects` for explicit object IDs only, `query_crm_data` for HubSpot-dialect queries | `dispatch_readonly` for any read: a count, a SOQL query or a search |
| Limits | One object type per query, no JOINs, `hs_object_id` as the id | Never `dispatch` a read or an operation that was not described; there is no delete |

HubSpot's `query_crm_data` has a single required parameter, `sql`. Free text or any other parameter name produces a raw "Missing required field" error that does not name the field. For simple filters, `search_crm_objects` is the easier path.

On Salesforce the four tools form one flow that is used every time. `dispatch` is reserved for the write that the owner approved, and it enforces the signed-in user's access. The Headless 360 server is added by the owner as a custom connector with a per-org address.

A general rule precedes the tool choice. Where a connector is registered both as the owner's entry and as the plugin's manifest copy (`small-business:<manifest key>`, tool prefix `mcp__plugin_small-business_`), Claude is to call the authorized one, and the owner's if both are. A refusal from the copy while the owner's entry is live does not mean "not connected" and does not justify a skill's degradation path or a request for exports, according to `connector-neutrality.md`.